A cloud architect is asked to extend a text-sorting service to more languages. Volume will grow, and he wants to know which platform features helped another company expand without losing quality.

Anthropic's case study on Aura Intelligence names the features that Aura used with Claude in Amazon Bedrock. Prompt caching and vector search capabilities optimized Aura's technical operations. Automated scaling and pay-per-use pricing let the company efficiently expand its multilingual content classification while maintaining accuracy across languages. The case study also notes that everything stayed within AWS infrastructure, so Aura maintained robust security while scaling its AI capabilities. Aura already used AWS services before the Bedrock integration.